Before editing the code of the Anthropic Computer Use Demo, a developer needs a Python virtual environment (venv), the project's development dependencies, and its pre-commit hooks. One script in the `computer-use-demo` project of the anthropics/claude-quickstarts repository prepares all three, so they do not have to be set up one at a time. That script is `setup.sh`, and it opens the demo's development steps:

```bash
./setup.sh
```